An advisor's `model` setting in the advisor tool (beta) names the model that serves as advisor to the executor, which is the model using the tool. The allowed values depend on the executor. Under Claude Opus 5.5 there are several choices, including Claude Opus 5.5 itself and Claude Fable 5.1. Under Claude Fable 5.2 there are two: `claude-fable-5-2` and `claude-mythos-5-2`. The API answers any other advisor with a 400 error, so the advisor's `model` should be updated in the same change that switches the executor to Claude Fable 5.2.